Each update that changes a Claude Managed Agents agent on Amazon Bedrock raises `version`, a counter that begins at 1, while `updated_at` gives the time the version was written. Other values hold steady across versions: `created_at` (the creation time of version 1), `created_by`, and `resource_arn`, which identifies the agent rather than an IAM role and is null when the agent was created without an ARN. An unarchived agent has a null `archived_at`. The Anthropic Terraform provider exposes all of these as read-only attributes of `anthropic_beta_bedrock_agent`.